**Roles and the MCP tunnels screens**

Roles in your organization control what the Claude Console allows for MCP tunnels, which are in research preview on Claude Platform. Admins create and archive tunnels, rotate the tunnel token, and manage certificates. Developers can open the **MCP tunnels** page and tunnel details but cannot change them. A separate permission, managing federation rules, decides whether the **Set up programmatic access** toggle appears; it is off by default. Without that permission, a notice takes the toggle's place, the tunnel stack uses the manual flow, and the remaining create steps are identical.